**How to update a live artifact in Claude Cowork**

Live artifacts, the artifacts created in Claude Cowork before August 19, 2026, can't be edited in place. To change one, you republish it as a new artifact.

*Before you start.* Look at the Claude message box. If it no longer offers "Chat" and "Cowork" options, you are on the new Claude experience, which combines chat and Cowork, and some of the steps below may look different on your screen. That experience is rolling out to Pro, Max, and Ultra plans. Team and Enterprise plans get it where the **Chat and Cowork unified** setting is turned on.

*Steps.*

1. Select "Artifacts" in the sidebar.
2. Find the artifact you want. Live artifacts carry a "Cowork" label, and the "Filter by" dropdown at the top right narrows the view.
3. Open the live artifact and click "Share."
4. Choose the option to republish it as a new artifact.
5. If you shared this live artifact earlier, the dialog displays the link it already has.

*After republishing.* The new artifact can be edited like any other artifact. You don't have to send out a replacement link, because everyone who has the existing one sees the new version through it.